Each row of a conversation sidebar can show a short summary, when the session last changed, its git branch and working directory, and a custom title or tag if one was assigned. In the Claude Agent SDK for Python (0.1.51 or newer), all of that arrives in one `SDKSessionInfo` per session from `list_sessions()`.

```python
from datetime import datetime
from claude_agent_sdk import list_sessions

rows = [
    {
        "summary": s.summary,
        "modified": datetime.fromtimestamp(s.last_modified / 1000).strftime("%H:%M:%S"),
        "branch": s.git_branch or "-",
        "tag": s.tag or "-",
    }
    for s in list_sessions(directory=DEMO_DIR)  # project path
]
```